`subject` and `scope` are optional `auth` fields on an `oauth2_jwt_bearer` credential in the Claude Tag API (beta, Claude Enterprise organizations only). They set two claims in the JSON Web Token (JWT) that Claude Tag signs: `subject` becomes `sub`, and `scope` becomes the claim of the same name. The scope is sent nowhere except in the JWT. A service that doesn't read it there can issue an access token with more or less access than you asked for.